# Comparing three patterns of contract in Claude for Manufacturing

The contracts under `shared/contracts/` in the Claude for Manufacturing plugin (anthropics/claude-plugins-official on GitHub) each define a data shape with a producer and a consumer. They differ in who does the consuming. Chains are the plugin's numbered sequences of skills.

**One skill hands to another.** In chain 4, `breakdown-diagnosis` passes `downtime-record.md` to `daily-production-report`. The `variant-manifest.md` contract runs from `design-space-explore` to `trade-study-report` and has no chain number. In Chain 1, `quote-build` receives `intake-form.md` from `customer-inquiry-intake` and also receives `geometry-estimate.md`. That estimate can come from the design step of `rfq-to-quote` or from an estimator working by hand. Dated 2026-10-13, it was contract number seven, and no earlier contract had been emitted by a chain skill instead of an atomic one. It took that form because its design step is part of Chain 1 itself.

**A skill hands to its own later runs.** `daily-production-report` emits `floor-layout.md` during its setup turn. The layout is kept in the plant profile, and each subsequent run of the skill reads it. This contract belongs to chain 3.

**A skill writes rows for a dashboard.** Some contracts are stored records rather than handoffs between two skills. Their consumer is a live dashboard, which a later run rebuilds from the rows left by earlier runs, as described in `live-dashboard.md`.

The common contract rules cover stored records as well as handoffs. Stored records carry one additional requirement, which is that each write is keyed. Running the same job again replaces that job's own row, and a second row is never added.